**I've got Claude working in two threads in the same Slack channel. Same channel means same working directory, so the second thread can pick up the files the first one made, yes?**

No. In Claude Tag, two threads in one channel are two separate sessions, and each has its own isolated sandbox, the working environment where Claude runs code and edits files. Sessions don't share state directly, so being in the same channel doesn't give the second thread the first thread's sandbox. What the two threads have in common is the channel's access, since an admin sets connections per channel. To continue a piece of work in the session that was doing it, reply in its thread.